For a video studio's internal bot, Claude runs shell commands that list and convert subtitle files. Nadia, the developer, flattens each command's outcome into one sentence before continuing the conversation, which loses the exit status and the produced files. The beta Claude Messages API offers the `bash_code_execution_tool_result` block for results of the `bash_code_execution` server tool. It requires `content` and `tool_use_id` and accepts an optional `cache_control`. On success, `content` is a `bash_code_execution_result` with `stdout`, `stderr`, a numeric `return_code` and its own `content` array of `bash_code_execution_output` entries, each holding a `file_id`.

```json
{
  "type": "bash_code_execution_tool_result",
  "tool_use_id": "srvtoolu_abc123",
  "content": {
    "type": "bash_code_execution_result",
    "stdout": "converted 3 files",
    "stderr": "",
    "return_code": 0,
    "content": [
      {"type": "bash_code_execution_output", "file_id": "<file id>"}
    ]
  }
}
```

Keeping the block in this structure preserves everything that her one-sentence summary dropped.